**`ghcr.io/modelcontextprotocol/inspector`**

`ghcr.io/modelcontextprotocol/inspector` is the container image of the MCP Inspector, the tool for connecting to and examining Model Context Protocol (MCP) servers. It is published to GitHub Container Registry for two platforms, `linux/amd64` and `linux/arm64`. Start it like this:

```bash
docker run --rm -p 127.0.0.1:6274:6274 ghcr.io/modelcontextprotocol/inspector
```

The `127.0.0.1:` prefix in the `-p` mapping must stay. It publishes port `6274` on the host's loopback address only, instead of on every host interface.